Claude Mythos 5.2, Claude Mythos 5.1 and Claude Mythos 5 are limited-availability Claude models. Only organizations verified through one of Anthropic's verification programs, such as the Cyber Verification Program, can use them. An organization requests access by applying to the program that covers its use case. All three have a 1M-token context window and a 128K-token max output. Claude Mythos 5.2 has a base price of $8 per million input tokens and $40 per million output tokens, while Claude Mythos 5.1 and Claude Mythos 5 are each priced at $10 and $50.